Back in September 2026, an engineer at an airline's internal tools group shelved a Claude project because it depended on a feature that was still in beta. Planning the next quarter, she needs to know whether the ticket is still blocked.

The feature was inference hooks, and the block is gone: on October 20, 2026, inference hooks came out of beta for Claude Enterprise organizations. The airline has a Claude Enterprise organization, so the change covers it. The announcement named only that organization type.

A similar name from the same date can cause confusion. Organization webhooks, added to the Admin API on October 20, 2026, are a different feature. They report restrictions and bans on user profiles, and they launched in beta with the `webhooks-2026-10-07` beta header.